New code in Anthropic's TypeScript SDK begins either unexported or inside `src/internal/`, and it becomes public only by deliberate choice. The cause is the `exports` map of the package, which exposes every module outside `src/internal/` and `src/lib/internal/`. Whatever a user can import without going into those directories counts as public, even if no documentation mentions it. The rule is stated in `CLAUDE.md`, the contributor guide in the anthropic-sdk-typescript repository.